Four administrators share responsibility for the tools connected to Claude at a software company. They keep a spreadsheet of changes to automatic sign-in settings, but people forget to fill it in, especially when they set things up while adding a new tool.

The Compliance API already keeps this record. An `mcp_server_managed_auth_updated` activity means that an MCP server's enterprise managed authorization (auto-connect) settings were set, changed or cleared. It also covers settings supplied while the server was being added or edited, which is the case the spreadsheet misses.

```
GET /v1/compliance/activities?activity_types[]=mcp_server_managed_auth_updated
```

Each activity identifies the server with `mcp_server_id` and `mcp_server_name`. A page can hold fewer than `limit` activities while `has_more` is `true`, so their script keeps paging until `has_more` is `false`.